**Q: I came across Catalyst by Zoho while browsing plugins for Claude. I assumed it was only a place to host websites. Have I got that right?**

That picture is too narrow. Hosting does appear in its tagline, "Build, deploy and host apps.", but the Claude marketplace listing describes Catalyst by Zoho as a full-stack development platform. The listing names four kinds of things that it is meant for building: web applications, APIs, automation workflows, and AI-powered software. Web applications are therefore one item of four. The same listing says that the plugin makes it easier to create backends and to manage databases and storage, among other tasks.